After hours of browsing supplier sites, a procurement agent's second-opinion calls start coming back as errors. A staging copy of the same agent fails differently, right from its first consultation.

Both use the advisor tool, in beta on Claude's Messages API with the header `advisor-tool-2026-03-01`. It lets the executor model consult an advisor model that reads the transcript. The `error_code` inside the `advisor_tool_result_error` content explains each failure:

| `error_code` | Cause |
| --- | --- |
| `prompt_too_long` | The transcript was larger than the advisor model's context window. |
| `model_not_found` | The advisor model set in the tool's `model` field is not available. |
| `unavailable` | Some other advisor failure occurred. |

If the long-running agent sees `prompt_too_long`, the conversation has outgrown the advisor's window. If staging sees `model_not_found`, the developer should look at the configured model ID. Neither error fails the request, and the executor goes on without further advice.